**Our language-tutor app sends a system message at turn ten saying "switch to Spanish from here on." Does Claude see it at turn ten when we go through the OpenAI SDK?**

No, its position is discarded. Anthropic's OpenAI SDK compatibility layer hoists every system and developer message out of the conversation, wherever it appears. It concatenates them with a single newline (`\n`) between each and supplies the result as Claude's top-level `system` field, ahead of every message. Your Spanish instruction ends up joined to the opening system prompt, not at turn ten.

To add system instructions partway through a conversation, use mid-conversation system messages in the native Claude API. Prompt caching is in the same position: the compatibility layer doesn't support it, and it requires the native Claude API.